**Q: Where does `customer-inquiry-intake` sit in the Claude for Manufacturing workflow, and what is it measured on?**

It is step 1 of Chain 1, the plugin's sequence named "RFQ to quote," where RFQ means a customer's request for quote. The skill feeds `data-consolidate` and then `quote-build`. Its intake form is written in exactly the shape that `quote-build` consumes.

The metric named for it is quote turnaround. Chain 1's first two approval gates also arise in this skill, and both belong to the estimator: sending the drafted questions to the customer is the first, and confirming the bid/no-bid recommendation is the second.